**What `model-context-window-exceeded-2025-08-26` switches on**

`model-context-window-exceeded-2025-08-26` is a beta header for the Claude Messages API. Adding it to a request for a model earlier than Claude 4.5 enables the stop reason `model_context_window_exceeded`, which reports that Claude stopped at the model's context window limit. Requests to Claude 4.5 and later models have no need for it, because on those models the API can return that `stop_reason` value without any such header.